A wedding cake from Anneke's catering company arrived late and damaged, and the couple's family is upset. She has been automating routine messages with AI and wonders whether the automation should take this reply too.

Claude Academy's AI Fluency for Small Businesses course puts this in the task category "Human should handle." The category covers high-stakes decisions, emotionally sensitive situations and complex judgment. Its examples are resolving a complaint, negotiating a contract and handling a service failure. A damaged wedding cake is both a service failure and an emotionally sensitive situation, so Anneke deals with the family herself. Her upcoming contract negotiation with a venue stays with her for the same reason. The course's other two categories, "AI can handle" and "AI can assist, human decides," are where her automation candidates come from.